**Are all compaction errors from `count_tokens` 400s?**

*My handler treats every error code starting with `compaction_` as a 400 Bad Request. Safe assumption?*

Not quite, since one code breaks the pattern. On the Claude API's `POST /v1/messages/count_tokens` endpoint, which counts a Message's tokens without creating it, six compaction-related codes come with HTTP status 400:

- `compaction_block_ambiguous`
- `compaction_block_misplaced`
- `compaction_content_mismatch`
- `compaction_nothing_to_summarize`
- `compaction_signature_invalid`
- `compaction_tool_changes_mismatch`

The seventh, `compaction_unavailable`, is returned with HTTP status 529. A handler that inspects only 400 responses will miss it. All seven codes appear as the value of `error.details.error_code` in the response body, so matching on that field catches the whole group regardless of status.